**Troubleshooting: an MCP server rejects `prompts/get` or `resources/read` over Streamable HTTP**

*Symptom.* A Model Context Protocol (MCP) client sends a well-formed JSON-RPC body, yet the request is rejected by the server or by a gateway in front of it.

*Background.* SEP-2243, the MCP proposal created on 2026-02-04, has clients repeat body fields in HTTP headers. `Mcp-Name` mirrors `params.name` or `params.uri` and is required on POSTs for `tools/call`, `resources/read` and `prompts/get`. Anything that processes the message body MUST reject a request whose header values do not match the body. That covers network intermediaries that read the body as well as the MCP server, so the rejection may come from either place.

*Check 1: a stale name.* The request below asks for the prompt `code_review` but carries a name left over from an earlier tool call.

```http
POST /mcp HTTP/1.1
Content-Type: application/json
Mcp-Method: prompts/get
Mcp-Name: get_weather

{"jsonrpc":"2.0","id":3,"method":"prompts/get","params":{"name":"code_review","arguments":{"language":"python"}}}
```

For `prompts/get`, the header takes the prompt name from `params.name`, so the correct line is `Mcp-Name: code_review`.

*Check 2: a shortened resource identifier.* For `resources/read`, the header carries the URI found in `params.uri`. When the body reads `file:///projects/myapp/config.json`, a header of `Mcp-Name: config.json` does not match. Send `Mcp-Method: resources/read` with `Mcp-Name: file:///projects/myapp/config.json`.

*Fix.* Derive `Mcp-Method` and `Mcp-Name` from the body of the request being sent, each time it is sent. If the headers already match, consult the current MCP specification and its changelog, since SEP-2243 does not reflect changes made after it was finalized.